A `budget` object (`Budget` in C# and Go) can be passed when you create or update a scheduled deployment in Claude Managed Agents (beta). Its shape matches a session budget:

```json
{"type": "limit", "max_list_cost": {"amount": "2000", "currency": "USD"}}
```

The `amount` is in cents, so `"2000"` is $20. Every session that the deployment starts behaves like any other budgeted session and pauses with `budget_reached` once its own list cost reaches the cap.